The Visual Studio linker configuration in the Zoom plugin's Build Errors Guide covers two settings for a Zoom Video SDK for Windows project, and each one has an entry for the SDK and an entry for jsoncpp. Linker → General → Additional Library Directories is set to:

```
$(SolutionDir)SDK\lib
C:\vcpkg\packages\jsoncpp_x64-windows\lib
```

Linker → Input → Additional Dependencies is set to:

```
sdk.lib
jsoncpp.lib
```